Three situations fall outside the Compliance API's general rule for transient errors: local sessions temporarily unavailable, a delete not run, and Security posture errors. A local session is one that runs on a user's machine. In the remaining cases, a transient failure is retried with exponential backoff, provided that `x-should-retry` is not `false`. The statuses covered by this rule are 502, 503, 504 and 529.